**Reports from the Tines 3B connector**

The Tines 3B connector for Claude can pull usage and dependency reports from a user's tenant on Tines 3B, a platform for building agents, apps, and automations. Its Claude marketplace listing places reporting under the capability "Administer and report." Four report tools appear among the connector's listed tools:

```
get_ai_report
get_billable_usage_report
get_connectors_report
get_dependencies_report
```